**Q: Checking before I add it: the pyvar-operational-risk skill does both Basel SMA capital and loss distribution modelling, right?**

Yes, both are there. The skill `pyvar-operational-risk`, included in the Pyvar Operational Risk plugin on the Claude marketplace, lists Basel SMA capital among its functions, along with the loss distribution approach (written "LDA/AMA" in its description) and OpVaR.

The description names four further items: RCSA scoring, KRI breach detection, scenario analysis and BEICF. These named items are not the whole set, since the skill runs 44 of pyvar's operational-risk functions in total on the live pyvar.com API. The plugin's listing also mentions cyber, model and IT risk among the areas that it covers.